**Email to a teammate picking up the sign-in project**

Subject: Handing over the Claude login work

Hi Tomasz,

Here is where the project stands. Many of our trial users already have Claude accounts, and we want them to register without inventing another password. The feature for that is Signing in with Claude, part of Claude Platform OAuth, which lets people sign up for our product and log in to it with their Claude account.

The work falls into three stages. First, set up our OAuth app for sign-in. The app is our product's registration with Anthropic. Second, build the ways in: people can sign up from our connector or sign in from our product. Third, publish the app for review, which is the step that opens it to any Claude user, so leave room for it ahead of the announcement.

You may be asked about Linked billing, the other feature on the same service, where customers pay for Claude usage through their own Claude organization. Its path also ends in publication. Before the app is live only test users can link it, so that team would add a test customer's approver, link and bill the customer, and then test and publish.

Please keep the beta status visible in your plan. Claude Platform OAuth is a Beta Service, meaning prerelease software. We get it under our agreement with Anthropic, such as the Commercial Terms of Service, together with the Service Specific Terms. Anthropic can change endpoints, parameters, and behavior during the beta, and the service might not be suitable for production use.

Thanks,
Mei